**Why do two things start when I comment `@claude review`?**

*Weird one: I comment `@claude review` to get a review, and our Claude workflow in GitHub Actions kicks off too. Is Code Review launching it?*

Both are responding to the same comment. Claude Code Review, the managed pull request review service, treats `@claude review` as its command. The Claude Code GitHub Action, when it runs in interactive mode, uses `@claude` as its default trigger phrase. In a repository that has both, with that default unchanged, commenting `@claude review` starts the Action as well as Code Review. To separate them, set the Action's `trigger_phrase` input to a different phrase and replace each `@claude` in the workflow's `if` condition with that phrase.